**Rechecking access when a flagged message read is denied**

Teams working on Claude Models on Google Cloud (Anthropic managed) or Claude Platform on AWS sometimes need to revisit the procedure for getting access to the Safety Cases API and confirm that their setup matches every step in it. That review is the remedy on these two platforms when a request to read a flagged message returns status 403.